An AWS KMS key policy written for Claude's customer-managed encryption keys (CMEK) includes the Anthropic organization ID in its `kms:EncryptionContext:anthropic:org_uuid` condition. That entry should be checked before the key ARN is submitted. The **Add key** dialog, on Claude Platform and on Claude Enterprise alike, shows the value that the policy must contain under the label **Organization ID for the key policy**.